Where does the work happen when Claude creates a template, renders an image or takes any other action in Orshot? Orshot's answer is that each action takes place in a workspace belonging to the user. Isolation to that user's account is provided through OAuth, an authorization standard. This claim comes from Orshot and covers every action performed through the Orshot connector listed in the Claude marketplace.